`/ship` in Claude Code can go straight to the review on GitLab, Bitbucket, or Azure DevOps, commit nothing, and print no `/ship didn't commit or push` message. Push the branch yourself when that happens. Causes include:

- A Claude Code version before v2.1.348
- A self-hosted server whose web API Claude Code can't use, or one where you answered **No** or **Not now** to the question about your server
- A new branch, when the clone has several remotes or network settings block the host
- A session with a limited watch (Claude's follow-up work), such as one using a Claude API key or Amazon Bedrock